Anthropic's versioning policy leaves the set of Claude Messages API streaming event types open: new ones may be added. Names such as `message_start`, `content_block_start`, `content_block_delta`, `content_block_stop`, `message_delta`, `message_stop`, `ping` and `error` are therefore not a closed list. Code that parses the server-sent events should handle a type it doesn't recognize gracefully, so that the arrival of a new one doesn't break the client.